**I've been reading plan files off disk after each Claude Agent SDK plan mode run. Is there a cleaner place to get the plan?**

Yes, the message stream is the preferred source. With `permission_mode="plan"`, the agent plans without executing. Ask it to wrap the plan in `<plan></plan>` tags, collect the text blocks from `msg.content` while streaming, then extract what sits between the tags. In Python, where `agent` is an open `ClaudeSDKClient` that has been sent the query:

```python
plan_content = []
async for msg in agent.receive_response():
    if hasattr(msg, "content"):
        for block in msg.content:
            if hasattr(block, "text"):
                plan_content.append(block.text)
```

This is the cleanest approach because the content comes directly from the agent's response. Keep your file-reading code as a fallback, since the agent may save the plan with the Write tool instead.